Two deployments of a fleet-maintenance manual writer run on AWS. One sits in AWS GovCloud. The other is outside it and calls Claude on Amazon Bedrock (bedrock-runtime) through Converse. The team wants long manuals to continue after a pause in both.

Resumable Messages, which continues a paused turn with a resuming request, fits the goal, but neither deployment can use it as built. The feature is in beta on Amazon Bedrock and on Amazon Bedrock (bedrock-runtime), and in both cases it is not available in AWS GovCloud. That excludes the first deployment.

The second has a fixable problem. On bedrock-runtime, Resumable Messages works through InvokeModel only, and Converse is not supported. Switching those calls to InvokeModel puts that deployment on the supported path. The beta header is `resumption-2026-10-08`.